**Error costs of Computer Use and Claude Code**

Computer Use and Claude Code differ slightly in error cost, which is how much damage a mistake by the agent can do. For Computer Use the cost of an error is very low. For Claude Code it is low but not negligible. Both tackle complex problems in which mistakes are manageable.